To separate actual figures from projections, the first page of an initiation report in Anthropic's equity-research plugin adds a letter to each year: "A" for actual/historical and "E" for estimated/projected. Five years are shown. The three past years, `[Year-3]A` through `[Year-1]A`, are followed by the current year, `[Year]E`, and the next, `[Year+1]E`. This convention governs the financial and valuation metrics table in the initiating-coverage skill's report template, in the anthropics/financial-services repository.